**Running three custom workers against one environment on Google Cloud**

Suppose three copies of your own worker serve a single self-hosted environment for Claude Managed Agents (beta) on Claude Models on Google Cloud (Anthropic managed). All three receive the same environment ID, but each needs a worker ID of its own that the others never use. A worker repeats its ID unchanged every time it polls for work. If one copy leaves the ID off its requests, the `workers_polling` connection check does not count it. The header that carries the ID is `Anthropic-Worker-ID`.